SKILL.md, the required instruction file of a Claude skill, should have a body kept to the essentials and under 500 lines, according to the skill-creator skill in Anthropic's financial-services repository. The aim is to minimize context bloat. When the body approaches that limit, content is split into separate files. The skill calls it very important to reference those files from SKILL.md and to describe clearly when to read them, so that the reader of the skill knows they exist and when to use them.